Recovering the real client details on an account-level entry in the Compliance API Activity Feed starts with the member's email domain. While that domain is unverified by the parent organization, `user_agent` reads `UNKNOWN`, `ip_address` reads `0.0.0.0`, and a `claude_user_settings_updated` entry has `null` in every `previous_value` and `current_value`. Domain verification brings back most of what these placeholders hide, but full restoration is not promised. It also extends any SSO requirement of the parent organization to everyone on that domain.